A genealogy-research app lets users launch long investigations, and the owner wants none of them to cost more than $25. The developer is about to type `25` into the request and needs to know the unit.

The unit is cents. In Claude Managed Agents (beta, header `managed-agents-2026-04-01`), the optional `budget` in the CreateSession body is a hard cap on the session's list-priced spend. Its `amount` is an integer string in cents, so `"2500"` is $25.00 and `"25"` would be a quarter of a dollar. `USD` is the only currency.

```json
{
  "agent": "agent_abc123",
  "environment_id": "env_abc123",
  "budget": {
    "type": "limit",
    "max_list_cost": { "amount": "2500", "currency": "USD" }
  }
}
```

The cap must be present at creation. A session update can change or remove a budget afterward, but it can never add one to a session that started without it.